**Q: All my per-cause fixes are merged. How do I know it's time to flip the production mismatch setting?**

Replay your captured slice of conversations and look for zero new drops on every cause that you fixed. In a preserved-thinking migration on the Claude API (for example, for Claude Fable 5.2), a drop is a `thinking` block discarded because the history before it changed. Once the slice is clean for those causes, ship `prefix_mismatch_behavior` as a separate change, the last one, with explicit approval from whoever owns the integration. Set it under the header that enables the field. If a measured cause remains unfixed, production cannot take `"error"`; `"drop_block"` is the stopgap.